**Is there a capability flag to advertise before using MCP result caching?**

There isn't one. SEP-2549, the Model Context Protocol proposal titled "TTL for List Results" (created 2026-04-09), requires no capability negotiation for its two caching fields: `ttlMs`, the freshness time in milliseconds, and `cacheScope`, which says who may cache a response. The server includes them in results from `tools/list`, `prompts/list`, `resources/list`, `resources/read` and `resources/templates/list`. You may be thinking of `listChanged: true`, the capability tied to change notifications. A server MAY provide `ttlMs` without advertising `listChanged: true`, and the client then relies entirely on the TTL. For changes after the SEP reached Final status, read the current specification.